**Does the Claude API ignore a mistyped beta name?**

*I assumed an unknown value in `anthropic-beta` is silently dropped and the request runs without the feature. True?*

It isn't. The `anthropic-beta` header is how a request opts in to experimental Claude API features, and an invalid name in it makes the API answer with HTTP status `400` and error type `invalid_request_error`. You get an error response in place of a normal result. A request carrying this header would fail that way:

```http
anthropic-beta: invalid-beta-name
```

Names passed through the Python SDK's `betas` parameter are sent in the same header, so a typo there has the same effect. Fix it by replacing the value with the exact name from the feature's documentation, or retry without the header.